**So I gave Claude a place to save notes between conversations with the memory tool, and it works nicely. Who decides how long those notes live?**

You do. The memory tool, used on the Claude Messages API by including the `memory` tool in a `/v1/messages` request, relies on client-side memory storage, and data retention for that storage is under your control.

The tool is also rated eligible for all three of Anthropic's data handling arrangements for the Claude API: legacy zero data retention (Legacy ZDR), Enterprise Frontier Safeguards ZDR (EFS ZDR, in beta) and HIPAA readiness. An organization under any of them can use it without stepping outside the arrangement.